**Our team's release checklist keeps ending up in the `description` field of our Agent Skill. Is that the right home for it?**

No. Step-by-step material goes in the Markdown body of `SKILL.md`, below the YAML frontmatter. Agent Skills call that body Level 2, the instructions, and it is meant for procedural knowledge: workflows, best practices and guidance. The `description` has a different job, which is to say what the Skill does and when to use it so that Claude can match requests against it.

Timing is the practical difference. The `description` sits in the system prompt from startup. The body stays on disk until a request matches that description, at which point Claude reads `SKILL.md` from the filesystem with bash. Your checklist occupies the context window only from that read onward.